**How to find and choose a low-latency Claude model on Bedrock**

This procedure draws on the evaluation in the Claude Cookbook RAG guide (July 2, 2024). It assumes that the AWS CLI is installed and configured, which is one of the initial setup steps for reaching Claude on Bedrock, alongside installing an SDK for accessing Bedrock.

1. **List what your region offers.** The command for listing the Claude models available in a region has this form:

   ```
   aws bedrock list-foundation-models --region=<region> --by-provider anthropic --query "modelSummaries[*].modelId"
   ```

   The `<region>` placeholder stands for the region you want. For `us-west-2`, run:

   ```
   aws bedrock list-foundation-models --region=us-west-2 --by-provider anthropic --query "modelSummaries[*].modelId"
   ```

2. **Weigh speed against capabilities.** Where latency matters, the right model is one that responds quickly enough and still delivers the performance your application needs. Claude 3 Haiku had the fastest comparative latency among Claude models as of the July 2024 evaluation, a ranking that describes the models of that date.

3. **Evaluate on your own use case.** Test the candidates against the work they will really do, then keep the one that satisfies the latency requirement without dropping below the necessary performance.

4. **Study working examples for the rest of the application.** The Claude Cookbook provides interactive Jupyter notebooks that demonstrate functionality such as PDF handling and embeddings. Its RAG guide, for instance, builds retrieval augmented generation on an in-memory vector database with embeddings from Voyage AI.